A new associate installed the Legal Builder Hub plugin from Anthropic's claude-for-legal repository this morning, skipped setup, and went straight to adjusting settings with `/legal-builder-hub:customize`. She wonders why she was sent elsewhere.

The `customize` skill tells Claude to begin by reading two files, the plugin's config and the shared company profile one level up:

```
~/.claude/plugins/config/claude-for-legal/legal-builder-hub/CLAUDE.md
~/.claude/plugins/config/claude-for-legal/company-profile.md
```

When the plugin config does not exist, or still holds `[PLACEHOLDER]` values, the skill has Claude reply: "You haven't run setup yet. Run `/legal-builder-hub:cold-start-interview` first — customize is for adjusting a profile you already have."

Her next step is therefore the cold-start interview, the hub's first-run setup, which asks about practice type, industry, team size and tooling comfort. After that there is a profile to adjust.